A working mail configuration at a commercial greenhouse puzzles the contractor who inherited it. Alerts about the irrigation-planning agents arrive, yet no port number appears anywhere in the file. He wonders what else the server is filling in silently.

On a self-hosted Claude Managed Agents server, the answer is only the port. With `mail.port` (`CMA_MAIL__PORT`) absent, the server contacts the SMTP server on `587`, using STARTTLS. All the other email settings have no default: `mail.host`, `mail.from`, `mail.recipients`, `mail.username`, `mail.password` and `console.url`.

He can leave the file alone or spell out the same behavior:

```yaml
mail:
  host: smtp.example.com
  port: 587
  from: cma-server@example.com
  recipients:
    - alerts@example.com
```

Either way, the server has to reach the SMTP server directly on that port. A different port can be set, except `465`, which stops the server from starting.